How long a support reply should be depends on where the customer will read it. An email should stop at 3-5 paragraphs at most, a ticket response should fit in 1-3 short paragraphs that are structured and scannable, and a chat or instant message should make its point at once in 1-4 sentences. These limits are the length guidelines of `/draft-response`, the reply-drafting skill in Anthropic's customer-support plugin (anthropics/knowledge-work-plugins).